**An empty string where a project ID was expected**

A Go developer who sees `""` as the project ID on all rows of a Usage and Cost Analytics API report should check the request's grouping. The same symptom looks like `None` in Python, `nil` in Ruby, `Optional.empty()` in Java and `null` elsewhere. In this beta feature (header `analytics-usage-cost-2026-08-24`), the project ID stays empty on every row unless the request groups by `claude_project_id`, which is `ClaudeProjectID` in Go and C#, `claudeProjectId` in Java and `claudeProjectID` in PHP.